# How to draft a change request with `/change-request`

These steps use the change-request skill from the Operations plugin in Anthropic's `anthropics/knowledge-work-plugins` repository. The skill writes a structured change management request covering impact, risk and rollback.

**1. Install the plugin.**

```bash
claude plugin marketplace add anthropics/knowledge-work-plugins
claude plugin install operations@knowledge-work-plugins
```

**2. Invoke the skill with a description of the change.** The usage pattern is below, where `$ARGUMENTS` stands for your change description.

```
/change-request $ARGUMENTS
```

**3. State the justification.** The Business Justification section says why the change is needed. The template names cost savings, compliance, efficiency and risk reduction as kinds of reason.

**4. Name exactly who is affected.** The Impact Analysis table has four rows (Users, Systems, Processes and Cost), each rated High, Med, Low or None and paired with details. The skill's tips warn that "Everyone" is not an impact assessment, whereas "200 users in the billing team" is one.

**5. List the risks.** Each row of the Risk Assessment table holds a risk, its likelihood and its impact on an H/M/L scale, and a mitigation.

**6. Write the way back.** The skill advises always having a rollback plan, even when you are confident. The Rollback Plan is a step-by-step plan for reversing the change, with three parts: a trigger that says when to roll back, the steps for doing it, and a verification that confirms the rollback worked.

**7. Tell people early.** The skill's final tip gives the reason: "Surprises create resistance. Previews create buy-in."